Uploading your findings doesn't change a Safety Case by itself. In Enterprise Frontier Safeguards (beta), the change comes from Anthropic: after it reads a valid response file, meaning the JSON in which your team reports what its investigation found, it rewrites the Safety Case file in your Case bucket. The field that records this is `status.type`, which moves from `open` to `closed`. An invalid response file doesn't trigger the rewrite, so the field keeps showing `open`.